**Q: Before running the Claude Managed Agents notebooks in claude-cookbooks, I assume I have to install all their packages by hand. Is that right?**

No. In the `managed_agents` directory of the GitHub repository anthropics/claude-cookbooks, every notebook installs its own dependencies as you run it. Each one also prompts you for any credentials that it needs. The documented starting step is to set `ANTHROPIC_API_KEY` in your environment before opening a notebook in Jupyter. A few notebooks need more than that key: three examples require `GITHUB_TOKEN`, and the MongoDB Atlas notebook, `CMA_with_mongodb_atlas.ipynb`, requires `MONGO_URI`.